Creating invoices in bulk and importing credit card transactions are two QuickBooks Online jobs that Claude can take on through a plugin in the Claude marketplace. The same plugin covers the more general case too: its listing says users can "Create arbitrary QuickBooks transactions, including journal entries". That plugin is Meridian Connector for QuickBooks.